A backend written in Node.js, Python, Go, Java, PHP, Rust or .NET has a matching SumUp server SDK (software development kit). A developer adding SumUp payment processing to such a backend with Claude's help can rely on reference documentation for all seven, because that material is bundled with the SumUp plugin from the Claude plugin marketplace.